**Sorting refused customer-billed requests by HTTP status**

An app that charges Claude API usage to its customers through Claude Platform OAuth linked billing (beta) should expect both `402` and `403` refusals, and the status alone doesn't identify the cause. A spend cap, spend limit or credit problem produces `402 linked_organization_spend_limit_reached`. An organization that Anthropic can't bill, or a reply cut midway, produces `402 linked_organization_billing_unavailable`. Among the `403` codes are `user_profile_not_billable` and, when Anthropic has limited your organization to billing customers, `linked_billing_required`. A `402` refusal on `/v1/messages` looks like this:

```json
{
  "type": "error",
  "error": {
    "type": "billing_error",
    "message": "...",
    "details": {
      "error_code": "linked_organization_spend_limit_reached"
    }
  }
}
```